After every log query, an on-call incident bot built on the Claude API is told to write a "notes so far" paragraph, which its developer pastes into the next request. She wants the bot to weigh each result before choosing the next tool and to remember why it ruled out the database when an engineer follows up.

Thinking, the work Claude does before answering, covers both goals. An agent with thinking can reason between tool calls and keep its reasoning from one turn to the next. Anthropic's example "Build an agent that thinks across tool calls" shows this with a small inventory agent.

Her code needs to store the thinking blocks from each response and send them back. That is required during a tool loop. In other turns it is recommended, because the models that keep earlier blocks use that reasoning.